**Choosing a TRES Finance report for a period-end cost basis close**

Closing cost basis at period end, tying realized gains to profit and loss, following unrealized gains, and handing an auditor a summary with a breakdown are tasks that one TRES Finance report covers. Asset Roll Forward is the quantity-only version of it, so that report tracks quantities without the cost basis. The one that the tres-report-advisor catalog in the TRES Finance plugin for Claude Code regards as the auditor-ready cost basis reconciliation is Cost Basis Roll Forward.